**Why can't our Claude apps gateway just send laptops its own address?**

*The gateway already pushes managed policies to developers by IdP group. Can't it push the sign-in configuration the same way so I don't have to touch every machine?*

It can't. The login keys are what tell Claude Code where the Claude apps gateway is, so a machine that lacks them has no gateway to receive them from. Each developer machine has to be pointed at the gateway from the client side, through Claude Code's managed settings, which an administrator places on the device. The `managed` policies in `gateway.yaml` cover things like available models and permissions, but the login keys have to arrive on the machine by your own device-management route.